A language-exchange app keeps its chats flowing after a declined message by passing Claude Opus 5.6 a home-made line: "The last message was blocked." Learners then see the tutor comment that the block seems like an error, which leaves the app appearing to argue with itself.

The decline came from a safety classifier and reached the app as a normal Claude API response with `stop_reason: "refusal"`. What followed is a known behavior called a disputed refusal. When an application tells Claude Opus 5.6 about a refusal and continues the conversation, the model might say that the refusal looks mistaken.

Anthropic's documentation suggests wording for describing a refusal to the model. The developer replaces the improvised line with that wording. This reduces such remarks from Claude Opus 5.6, though it isn't stated to end them entirely.